**The computer use toolset on Claude Fable 5.2**

The computer use toolset, declared as `computer_toolset_20260801`, replaces the earlier `computer_20251124` tool when an application moves to Claude Fable 5.2. Adopting it takes two edits: declare the toolset in the request, and update the agent loop so that it works with the toolset. Claude Opus 5 and Claude Opus 4.8 both accept `computer_20251124`, so code from either model may still carry it. Claude Fable 5.2 answers that older tool with a 400 error on every platform except Amazon Bedrock.